**One row in my Claude ticket routing test results has a blank summary, a blank category, `False`, and yet real token usage. Bug?**

That row matches what the Python evaluation function in Anthropic's ticket routing guide returns when Claude declines a ticket:

```python
usage = message.usage
if message.stop_reason == "refusal":
    return "", "", False, usage
```

The four values are the summary, the intent (the predicted category), the correctness flag and the call's token usage. A refusal is scored as a wrong classification, which explains the two empty strings and the `False`. Returning a result here means that a single refusal doesn't stop the rest of the evaluation from running. The usage is still passed back because some refusals are billed, so those tokens belong in your cost-per-classification figure.